The date 2026-10-21 appears twice in the example call that lists an organization's Claude Tag Slack workspaces through the Claude API (`GET /v1/organizations/claude_tag/slack_workspaces`, in beta). On its own it is the value of `anthropic-version`. It also ends the beta name, `experimental-claude-tag-2026-10-21`, which the List Slack Workspaces example sends in the `anthropic-beta` header. In curl the two headers look like this:

```bash
-H 'anthropic-version: 2026-10-21' \
-H 'anthropic-beta: experimental-claude-tag-2026-10-21'
```